# Worked example: one candidate cause, from chain to corrective action

The root-cause-capa skill in Anthropic's Claude for Manufacturing plugin has Claude write each possible root cause as a chain of steps that carry their own evidence. Its reference gives this illustrative candidate, "material hardness above nominal":

`LOT-77219 hardness 232 HB against 187–217 HB required` → `tool wear accelerated across the run` → `true position drifted out at OP30`

**For:** The material cert reports 232 HB. All 14 out-of-tolerance parts trace to LOT-77219, and none trace to LOT-77188, which ran on the same cell that week.

**Against:** Spindle load rose across the run on both lots, which a material-only cause does not explain.

**Confirming test:** Hardness-test three retained parts from each lot.

**Killing test:** LOT-77188 parts show the same drift on re-measure.

Each link can be checked separately, so an unsupported link stays visible where a one-word cause would hide it. Candidates are ranked by the strength of their evidence, and because each carries both tests, the quality engineer can run the cheapest test that discriminates between them instead of working down from the top.

Stopping at "the tool was worn" would record only a symptom. The reference pairs that symptom with a tool-change interval set for a different material. It likewise pairs "the operator misread the print" with two revisions in circulation and an uncontrolled shop copy, and "the gage read wrong" with a calibration lapse that nothing flagged.

The chain matters again in the 8D, an eight-discipline problem-solving report. Every corrective action in D5 must address the D4 root cause and name the link it breaks. An action tied to no link counts as an improvement, which is worth doing but belongs elsewhere. According to the reference, mixing the two is how a CAPA (corrective and preventive action) closes without fixing anything.